Fixing the generator instead of the filter is how Claude Platform's eval health checklist treats flaws in pipeline-produced test cases. The generator is whatever pipeline creates the cases for an eval (an evaluation suite). The checklist reads a defective case as a symptom of a fault upstream in that pipeline. Its instruction is to adjust the generator and then regenerate the cases. Patching the one visible item is discouraged because sibling cases, built by the same faulty logic, stay in the set with the same bug.